A Zoom chatbot that has to move through several steps of a task can do it one card at a time. Each card carries buttons, and every click makes the app update the state it has stored and answer with the card for the following step, starting from a step 1 card and continuing until the workflow is complete. This is the multi-step workflow pattern for the Zoom Chatbot API given in the team-chat skill of the partner-built Zoom plugin, in Anthropic's knowledge-work-plugins repository on GitHub.